Each quarter Benedikt, an analyst at a manufacturing firm, retypes Claude API figures from his screen into a spreadsheet for a management report. The copying is slow, and last time he swapped two digits.

Both reporting pages in the Claude Console have an export button that removes this step. On the Usage page (platform.claude.com/usage), it downloads a CSV of the displayed usage data for further analysis or reporting. On the Cost page (platform.claude.com/cost), it downloads a CSV of the cost data for records or further analysis. Benedikt first makes his selections, such as Workspace, model, and month, plus the API key on the Usage page. He then clicks export on each page and opens the two CSV files in his spreadsheet. The pages are visible to the Developer, Billing, and Admin roles.